**Q: Code review flagged that only some of our Claude API calls carry `user-profiles-billing-2026-10-01`. Is that a bug?**

Not necessarily. `user-profiles-billing-2026-10-01` is the beta header for Linked billing, the Claude API beta that lets your customers pay for their Claude usage in your product through their own Claude organization. The header is needed only on requests that send `billing_policy`. To settle the review, check each call for `billing_policy`: where it is present, the header has to be there too, and where it is absent, the call doesn't need the header. A mixed codebase is fine as long as that pairing holds.